`send(EventSendParams)` on `client.beta().sessions().events()` sends events to a Managed Agents session. This beta method of the Anthropic Rust SDK calls `POST /v1/sessions/{session_id}/events` and returns `BetaManagedAgentsSendSessionEvents` when awaited. The same path, read with `GET`, is what the `list` method of the events resource uses.

```rust
// params is an EventSendParams
client.beta().sessions().events().send(params).await // BetaManagedAgentsSendSessionEvents
```